`resultType` is a string field inside the `result` object of a Model Context Protocol (MCP) result response in specification 2026-07-28. It supports polymorphic results, meaning servers can return different structures depending on the outcome of a request, and clients use it to determine how to parse and handle `result`. The value `"complete"` says the request succeeded and the result holds the final content. The value `"input_required"` says the request is incomplete and the result contains an `InputRequiredResult` object with the additional information needed.

```typescript
result: {
  resultType: string;
  [key: string]: unknown;
};
```